App Attest is the Claude API authentication method for iOS and macOS apps, and it lets an app call Claude straight from the device. What it reaches is specific: Messages and token counting, within one workspace of your organization. It is one of the methods available to accounts and organizations in the Claude Console (`platform.claude.com`).